A knowledge-management lead at a large firm already uses Harvey and wonders how Claude models perform on Harvey's own tests, and whether Harvey's material can be reached from inside Claude.

Harvey addressed both points in a statement on Anthropic's Claude for legal teams page. It said that Claude Opus 4.7 scored 90.9% on Harvey's BigLaw Bench, "the highest of any Claude model." It also said that the Harvey for Claude Connector "brings our legal intelligence directly into Claude." The figure is Harvey's, measured on Harvey's benchmark, and it applies to Claude Opus 4.7. Harvey framed both as part of deepening its partnership with Anthropic, calling legal "one of the most compelling industries for AI transformation."